Ask what should reach your local Claude Code session while you are away from the keyboard. If it is your own direction, given from the Claude mobile app or claude.ai, the feature you want is Remote Control. If it is messages, alerts, or webhooks coming from sources outside Claude and forwarded into the open session, the feature is channels, a research preview that Team and Enterprise organizations must explicitly enable.